# How to prepare plant data for the `quote-build` hours step

The `quote-build` skill in Anthropic's Claude for Manufacturing plugin draws plant-specific machining values from the `### Machining data` section of the `## Plant context` block. These steps cover what to supply.

**1. Add a `Machine classes` table.** Its columns are Machine class, Work centers, Cell, Setup hours, Tool change min and Basis. If it is missing, the plant cannot supply setup for geometry-derived hours (rung 3 of the skill's four-rung hours ladder). The skill names the gap, and the operation drops to rung 4, first principles, unless the estimator provides the setup.

**2. Provide cutting data.** Use a `Cutting data` table with the columns Material, Tool class, SFM, Chip load ipt and Basis, or name a tool library in one line:

```
Fusion tool library: <name>
```

With neither in place, the CAM path uses library feeds, which marks every operation `fusion_default` and puts it at rung 4. The feature path, the other route to geometry-derived hours, cannot calculate a cut time at all.

**3. Set the threshold for flagging variance between sources.**

```
Variance flag threshold: <percent>
```

Leaving the line out makes the skill use 15% and print "15% — default threshold, not plant-set" wherever a flag relies on it.

**4. Tag guesses.** A value in either table marked `Basis: assumed` is still used, and each operation it affects is labelled assumed.

**5. Declare time units in routing and actuals data.** The skill works in hours for setup and minutes per piece for run. A declared unit is converted exactly and the conversion appears once, as in "routing 7.00 min/pc = 0.117 h/pc". An undeclared unit keeps that data out of the operation until the plant states the unit. The dataset's `time_unit_flag` is carried onto the internal sheet.